Drill-me mode is one of two modes of the case-brief skill in the claude-for-legal law-student plugin. It opens by asking for the holding: "You've read this case. What's the holding? One sentence." A student who can't state it is sent back to read the case again, since the skill treats the brief as a memory aid and not a substitute for reading. After that, the student states facts, issue, reasoning and rule in turn, and Claude is told to push back on thin or wrong statements.